**Q: I'm reviewing a pull request for an MCP tool that provisions test environments and takes a while. It'll be called from claude.ai over our Claude Enterprise tunnel. What should I look for?**

Check what happens if the tool runs twice. Calls through a Claude Enterprise MCP tunnel, which links a private Model Context Protocol (MCP) server to claude.ai, can be interrupted. Long-running tools should therefore be safe to repeat.

For this tool, imagine that a call is cut off partway through and the same request is made again. If the second run would leave a duplicate environment or trip over the half-finished first one, ask the author to change the tool so that running it again does no harm.